**Can one wildcard cover many callback addresses?**

Not for deployed sites. Claude Platform OAuth (beta) compares a `redirect_uri` with the app's registered URIs exactly, so preview deployments on different subdomains each need their own HTTPS registration, and neither wildcards nor prefixes apply. Local development is the exception. A URI on `127.0.0.1`, `[::1]`, or `localhost` may use HTTP, and a port that changes between runs is handled by registering an asterisk as the port, as in `http://localhost:*/callback`.